# What `claude plugin validate` checks in a Claude Code marketplace

A Claude Code plugin marketplace is a directory or repository containing `.claude-plugin/marketplace.json`, a file that lists plugins and says where each one is fetched from. The command that checks it runs in your shell:

```bash
claude plugin validate ./my-marketplace
```

The validator reads files inside the marketplace directory and nothing else. Within that boundary it reports several kinds of problem.

**Broken JSON.** A syntax error appears as `json: Invalid JSON syntax: <reason>`.

**Missing required fields.** The marketplace file needs a `name`, an `owner` and a `plugins` array. Leaving out a required field produces a message such as `owner: Invalid input`.

**Bad names and paths.** A marketplace name or plugin name that breaks the naming rules is reported. So is a relative `source` containing `..`.

**Unknown fields.** A field that the validator doesn't recognize, whether at the top level of `marketplace.json` or inside a plugin entry, comes back as a warning.

**Plugin manifests.** For every plugin whose `source` is a relative path, the validator also examines that plugin's own `plugin.json`. Problems there take the form `plugins[N] plugin.json → <field>: <message>`.

A marketplace that passes all of these checks can still fail later, either when it is added to Claude Code or when a plugin is installed from it. Validation and installation catch different problems, so a marketplace author needs both: run the validate command after every edit, and install from the marketplace on your own machine before sharing it.